**A friend told me to use the feedback button to send Anthropic my Claude Cowork suggestion, but I can't find one. I'm on my company's Team plan.**

The button isn't there for you. Users on Team and Enterprise plans don't see a feedback button in the app. To pass along a suggestion about Claude Cowork, contact your organization admin or your Anthropic Contact.

Your friend's advice applies to the other plans: people on Free, Pro, Max, and Ultra share feedback with the feedback button in the app. Anthropic is iterating on Cowork based on feedback, so use whichever route matches the plan you're signed in with.